# How to Add a Script to a Custom Skill

A custom skill can bundle code that Claude runs while it follows the skill's `SKILL.md` instructions. These steps add a Python script named `render.py` to a skill called `render-chart`.

**1. Pick a language that exists where the skill will run.** Any available language works. In Claude Code, availability means what is installed on your machine. In chat on claude.ai, it means what the code-execution environment provides.

**2. Save the file under `scripts/`.** This folder sits inside the skill's own folder, beside `SKILL.md`. For a skill that ships in a plugin, the layout is:

```text
my-plugin/
└── skills/
    └── render-chart/
        ├── SKILL.md
        └── scripts/
            └── render.py
```

Executable code is what `scripts/` is for. A template, image, lookup table, or schema goes in a sibling `assets/` folder, and extra documentation that Claude reads when needed goes in `references/`.

**3. Write the command with `${CLAUDE_SKILL_DIR}`.**

```markdown
Run `python3 ${CLAUDE_SKILL_DIR}/scripts/render.py` to draw the chart.
```

When the skill loads, Claude Code and Cowork substitute the skill's folder for `${CLAUDE_SKILL_DIR}`. Despite its appearance, it is a placeholder in the skill's text and not an environment variable.

**4. Keep the relative path readable for chat.** On claude.ai, chat copies the entire skill folder, scripts and all, into the code execution sandbox. For that setting, the path should also be clear relative to `SKILL.md`, in the form `scripts/render.py`. One way is to state it alongside the command:

```markdown
Run `python3 ${CLAUDE_SKILL_DIR}/scripts/render.py` to draw the chart.
The script is `scripts/render.py`, relative to this file.
```